Picture a support chat that begins on Claude Haiku 4.5, moves to Claude Haiku 5.5 for a few turns, and then returns. On the first hop, the conversation's reasoning comes along. On the return hop, the thinking blocks (reasoning content) written by Claude Haiku 5.5 are taken out of the request by the Claude API, and no error reports it. The cause is one-way readability between these two models: Claude Haiku 4.5 has no way to read what Claude Haiku 5.5 put in its thinking blocks.